**My job has me flying around the Gulf and the wider Middle East most months. Where will Claude be available to me?**

Claude can be accessed in twelve Middle Eastern locations. Around the Gulf, those are Bahrain, Iraq, Kuwait, Oman, Qatar, Saudi Arabia and the United Arab Emirates. Toward the eastern Mediterranean, Claude is available in Israel, Jordan, Lebanon and Palestine. The twelfth is Türkiye, which the Claude Help Center article "Where can I access Claude?" writes as "Türkiye (Turkey)". Trips to Doha, Riyadh, Dubai, Amman or Istanbul all land you in a supported location. Before visiting another country in the region, check whether that article names it.